Posting to Zoom Team Chat under a user's own identity involves two scopes, `chat_message:write` and `chat_channel:read`, as listed in the `build-zoom-team-chat-app` skill of the partner-built Zoom plugin in Anthropic's knowledge-work-plugins repository. The app sends a JSON body such as this one, with a bearer access token in the `Authorization` header:

```javascript
body: JSON.stringify({
  message: 'Hello from CI/CD pipeline!',
  to_channel: 'CHANNEL_ID'
})
```

The request goes to the Team Chat API endpoint `POST https://api.zoom.us/v2/chat/users/me/messages`.